**`ant auth login --admin` fails with an API key message**

*I ran `ant auth login --profile admin --admin` to manage our Claude organization and got "This organization doesn't allow signing in without an API key". What does the flag do, and how do I get past this?*

In the `ant` CLI, `--admin` adds the `org:admin` scope on top of the scopes a sign-in already requests. When the sign-in fails with that message, rerun your sign-in commands with `--scope "org:admin"` in place of `--admin`:

```bash
unset ANTHROPIC_API_KEY
ant auth login --profile admin --scope "org:admin"
export ANTHROPIC_AUTH_TOKEN=$(ant auth print-credentials \
  --profile admin --access-token)
```

The token you get this way can manage your organization, but it can't call Claude.